**How to unpublish a server from the MCP Registry**

Unpublishing a server from the MCP Registry, the Model Context Protocol service at `https://registry.modelcontextprotocol.io` (currently in preview), is a status change. You set the server's status to `deleted` with the `mcp-publisher status` command.

**Step 1: Choose the scope.** Decide whether one release should go or the whole server.

**Step 2a: Remove one version.** Give the server name followed by the version number:

```bash
mcp-publisher status --status deleted --message "No longer maintained" \
  io.github.my-username/my-server 1.0.0
```

**Step 2b: Remove every version.** Add the `--all-versions` flag and end the command at the server name, with no version number:

```bash
mcp-publisher status --status deleted --all-versions --message "Project archived" \
  io.github.my-username/my-server
```

In both commands, replace `io.github.my-username/my-server` with your own server's name.

**Step 3: Check the result.** A server with the `deleted` status no longer appears in the registry's default API listings. It has not become unreachable, though: a request made with `include_deleted=true` can still retrieve it.

**What the command does not do.** Despite its name, the `deleted` status erases nothing. The MCP Registry never permanently removes server metadata. Deletion takes the server out of discovery and keeps the historical record, so whatever metadata you published for version `1.0.0` remains stored after either command above has run.